**Q: Am I right that the triage board from lead-triage is an extra, and I still get an answer in chat?**

A: Correct. The lead-triage skill in Anthropic's small-business plugin tells Claude to render the board after the short chat answer, never instead of it. The board is an HTML artifact in the house style defined in `../../shared/artifact-style.md`. It is a ranked table with each lead's composite score in mono, an urgency status pill per row (good / warn / critical) and a talking-points line under each lead.

One case changes the look. If the flat-score path fired, meaning the highest and lowest scores differed by less than 10 points, the page says so and the pill colors drop to neutral.